# One Voice for Many Skills: The Small Business Plugin's Shared Voice Profile

Anthropic's Small Business plugin, published in the knowledge-work-plugins repository on GitHub, bundles 44 skills for finance, sales, marketing, operations and hiring. Several of them write text that goes out under the business owner's name, and the plugin gives all of them one reference for how that owner sounds: the file `small-business/shared/voice-profile.md`. The owner's writing voice is learned a single time from real samples, stored in this file, and reused by every skill that writes on the owner's behalf.

The file instructs Claude to read it before drafting anything in the owner's name and, if a profile is already recorded, to use it. It gives two reasons for not rebuilding the profile on each run. Rebuilding wastes the owner's time, and it lets the voice drift from one skill to the next, a change the file says owners notice immediately.

Eleven skills read the profile:

- `outreach-composer`: prospect outreach and follow-up sequences
- `speed-to-lead`: instant replies to inbound inquiries
- `invoice-chase`: overdue-invoice reminders
- `review-reputation`: public review responses and win-back offers
- `inbox-manager`: email replies and drafts
- `social-content-engine`: post captions and copy
- `ticket-deflector`: customer service replies
- `hiring-screener`: candidate responses and rejections
- `grant-rfp-writer`: cover letters and application prose
- `inventory-planner`: vendor emails and PO cover notes
- `lead-triage`: follow-up drafts

Because all eleven draw on the same file, a correction entered there applies to each of them. The file names this as the point of sharing it: an owner who strikes "just following up" once should never see that phrase again from any skill.